**Q: I'm new to the ip-legal plugin. What does a matter file look like when I open one?**

The matter-workspace skill in Anthropic's claude-for-legal repository writes each matter's `matter.md` from a template. At the top sits a work-product header that differs by role; it follows the plugin config's `## Outputs` and the `## Who's using this` section of the practice-level CLAUDE.md, the plugin's practice profile. A title and four fields come next:

```markdown
# Matter: [Client] — [short description]

**Slug:** [slug]
**Opened:** [YYYY-MM-DD]
**Status:** active
**Confidentiality:** [standard / heightened / clean-team]
```

Six sections make up the body, in this order: Parties, Matter type, Key facts, Matter-specific overrides, Related matters, and Notes on confidentiality. Parties names the client and the counterparty or counterparties.